Raising `max_tokens`, the Claude API's per-response cap, from 16,384 to 64,000 improved both models on Anthropic's internal repository-task benchmark (one attempt per task, default effort on the Messages API). Claude Opus 5.5 rose from 57.6% to 75.6% of tasks solved, at an unchanged $5.38 USD per solved task. Claude Fable 5.2 rose from 20.3% at $27.96 USD to 77.4% at $24.42 USD. Costs are at list prices. The models were measured in separate runs, so the caps should be compared within each model only.